Code Review was used heavily by the Claude Code team under a norm of "trust but verify," Fiona Fung said at Code w/ Claude SF 2026. Claude handled style and linting, pull request feedback requests, catching and fixing bugs before a full commit, and adding tests. Humans reviewed where expertise matters. Fung wanted her legal partner involved in risk tolerance, domain experts on trust boundaries and security-sensitive code, and product managers and designers involved for product sense and taste.